With a paid Claude plan and a proven domain, an organization that submits to Anthropic's directory can ask to be Verified as an organization. Someone at Anthropic makes the decision. The status shouldn't be confused with the Verified label that a connector listing can carry, which has no separate application. The request starts on the **Submissions** page at claude.ai/directory/manage, where **Help and appeals** leads to **Request verified**.